**There are `"modified"` versions in my memory store, yet my backend never called `memories.update`. Is this a bug?**

Probably not. Check whether a session had the store attached. In Claude Managed Agents, attaching a memory store to a session through `resources[]` mounts it into the container as a filesystem directory, and the agent reads and writes it with its ordinary file tools. An agent-side write to that mount produces a memory version (an immutable `memver_...` snapshot) with `operation` set to `"modified"`, the same value that a host-side `memories.update` produces.

Agent edits and your own API changes therefore share one version history. To separate them, look at each version's `created_by` actor, or filter the version list by `session_id`. Memory stores are a public beta feature under the `agent-memory-2026-07-22` header.